Choosing between two Claude Code hook events (lifecycle points where your handlers run automatically) comes down to how often the work should happen. If something has to be prepared for every session, attach it to `SessionStart`. If a CI pipeline or a script should explicitly kick off a one-time dependency install or a scheduled cleanup, launch with `--init-only`, or with `-p` plus `--init` or `--maintenance`, and put the work in a `Setup` hook.